**Requests that fail after a teammate is removed**

If an integration with the Claude API stops authenticating right after a colleague is removed from the organization, look at which type of key it was using. Workspace API keys survive that event, and service account keys outlast their creator too. A key that belongs to the removed user as an individual does not survive it. That type is the personal key, which no longer functions once its user is out of the organization.